Placed above a function definition, `@beta_tool` from the Anthropic Python SDK generates a tool schema out of that function's signature and docstring, so a pure Python function can act as a tool for tool use (function calling). The example below has `Args:` and `Returns:` sections in its docstring and returns a JSON string.

```python
import json
from anthropic import Anthropic, beta_tool


@beta_tool
def get_weather(location: str) -> str:
    """Get the weather for a given location.

    Args:
        location: The city and state, for example, San Francisco, CA
    Returns:
        A JSON-encoded string with the location, temperature, and weather condition.
    """
    return json.dumps(
        {"location": location, "temperature": "68°F", "condition": "Sunny"}
    )
```